**Blocking a plugin MCP server doesn't revoke sign-ins**

Blocking a plugin's remote MCP server in Claude Desktop on 3P (third-party), which administrators do with `allowedPluginMcpServers` or `deniedPluginMcpServers`, stops new sessions from connecting to it. Removing the plugin has the same effect. Neither action revokes anything: sign-ins that users made earlier stay on their devices. An administrator who wants those sign-ins ended must revoke them at the authorization server for that MCP server.